Say a backend written in Go still runs an Anthropic Go SDK release older than 2.0.0, and its owners want their Claude API requests on API version `2026-10-21`. Each request has an API version, and with this SDK that version follows the major release in use. The step they need is therefore a major version upgrade: they switch the dependency and its imports to v2, at `github.com/anthropics/anthropic-sdk-go/v2`.